A name clash in the Claude Enterprise Plugins API can involve the plugin or one of its skills, and status 409 alone does not say which. Read `error.details.error_code`. If a library-marketplace plugin contains a skill that shares its name with an organization skill, the skill is given in `details.skill_name` and the code is `skill_name_taken`. If the marketplace already has a plugin by that name, the holder is given in `details.plugin_id` and the code is `plugin_name_taken`.